A Workload Identity Federation (WIF) rule that covers several workspaces, or all of them, needs each exchange request to say which workspace the minted token is for. `ant` CLI users do so with a federation profile containing `workspace_id`, selected by name through `ANTHROPIC_PROFILE`. Otherwise, the `wrkspc_...` ID goes in `ANTHROPIC_WORKSPACE_ID`, or in the `workspace_id` field of a raw request body. Leaving it out causes a `401 authentication_error`, which the Claude Console authentication history labels `workspace_id_required`.